**Test link only** and **Not approved** are connector statuses in sign-up from your connector, the beta feature that adds a **Continue with Claude** dialog box for people who add your connector in Claude. They are the statuses that connectors go back to when their open review request is canceled. That cancellation happens when a change to the OAuth app used by your live server starts a review of the app, and each connector in the request returns to one of the two.